# Change request review: "Revoke Anthropic's bucket access by disabling the key"

**Proposal.** All workspaces have left our Google Cloud bucket, which was customer-owned storage for Enterprise Frontier Safeguards (EFS, in beta) and holds their Sealed Safety Data. The author wants to disable the bucket's encryption key today to cut off Anthropic.

**Decision: rejected, resubmit with the changes below.**

*The method misses its goal.* A disabled key doesn't end Anthropic's access, since the accounts can still list and delete objects. Access ends with the removal of Anthropic's grants.

*The timing is too early.* Once writes stop, Anthropic still needs access to read what's stored and to delete what has expired. The grants stay until our Anthropic account team confirms that Anthropic has stopped using the bucket.

*The pipeline is still running.* A `terraform apply` of the setup file creates Anthropic's grants again. Stop that job first, then contact the account team and wait for the answer.

*Use this command after confirmation,* with the values from our last apply:

```bash
terraform destroy \
  -target=google_storage_bucket_iam_member.object \
  -target=google_storage_bucket_iam_member.list \
  -target=google_storage_bucket_iam_member.bucket \
  -target=google_storage_bucket_iam_member.review_object \
  -target=google_storage_bucket_iam_member.review_bucket \
  -var "project_id=acme-claude-storage" \
  -var "project_number=123456789012" \
  -var "organization_id=8a3f2c1e-5b7d-4e9a-a1c6-2f4e8d0b7c35" \
  -var "bucket_name=acme-claude-retention" \
  -var "region=us-east5"
```

*Acceptance test.* The plan adds nothing, changes nothing, and destroys `google_storage_bucket_iam_member` resources only. Attach the plan output and the account team's confirmation to the resubmitted request.